# Questions and answers: observability with the Anthropic C# SDK

**Does the Anthropic C# SDK produce traces of its own?**
Yes. Native support for OpenTelemetry tracing was added in version 12.56.0 (2026-10-14). A trace is made of spans, and an app collects them through a tracer provider.

**What does an app do to receive those spans?**
It adds the `com.anthropic.sdk.csharp*` source to its tracer provider. The name ends with an asterisk.

**How is the tracing disabled?**
There are two ways, and either works. Initialize the client with `OpenTelemetry = false`, or set this environment variable:

```sh
ANTHROPIC_OPEN_TELEMETRY=false
```

**Are telemetry destinations the same feature?**
No, although they shipped in the same release. Tracing is a client feature. Telemetry destinations were added to the Admin API in version 12.56.0, together with a telemetry destination test endpoint.

**A logging layer records every streamed event. Will it see events that the SDK does not know?**
It will from version 12.59.0 (2026-10-20), which changed the client to yield server-sent events with unrecognized event names. The logger should accept names outside the set it expects.

**Monitoring suggests that a workspace's rate limit needs changing. Can C# code do it?**
Workspace rate-limit updates were added to the Admin API in version 12.59.0.

**Which single version covers everything above?**
Version 12.59.0 is the earliest one that does.